### Building an inventory script that enumerates resources

*I'm new to IAM. My script on Claude Platform on AWS fetches the lists of models, files, skills, batches, user profiles, agents and sessions. How are those permissions named?*

For each of these collection routes (the path with no ID), a `GET` maps to an action made of `List` plus a plural noun, prefixed with `aws-external-anthropic`:

| `GET` route | Action |
| --- | --- |
| `/v1/models` | `ListModels` |
| `/v1/files` | `ListFiles` |
| `/v1/skills` | `ListSkills` |
| `/v1/messages/batches` | `ListBatchInferences` |
| `/v1/user_profiles` | `ListUserProfiles` |
| `/v1/agents` | `ListAgents` |
| `/v1/sessions` | `ListSessions` |

The batch action is `ListBatchInferences`, not "ListBatches". CloudTrail classifies all seven as Data events, meaning high-volume, data-plane operations.